**One missing keyword on a nested response class**

Leaving `static` off a class nested inside another class makes it unusable as a schema class for Claude structured outputs in Java. Two fixes exist: add the modifier, or move the class out to the top level.

```java
class Catalog {
    class BookList { public List<String> books; }        // can't be instantiated by the library
}

class Catalog {
    static class BookList { public List<String> books; } // works
}
```

The restriction comes from the library that the Claude Java SDK uses to deserialize JSON responses, which can't instantiate non-static inner classes. That library is Jackson Databind (`com.fasterxml.jackson.databind`).